**`${VAR}` and `${file:...}` expansion in `gateway.yaml`**

`${VAR}` and `${file:...}` are expansion forms that Claude apps gateway resolves at boot. Anthropic's example `gateway.yaml` for AWS (a working example rather than a supported production deployment) uses them for every credential, so the file holds no secret values. On ECS it references `${OIDC_CLIENT_SECRET}`, `${GATEWAY_JWT_SECRET}` and `${GATEWAY_POSTGRES_URL}`. On EKS it references mounted files instead:

```yaml
session:
  jwt_secret: ${GATEWAY_JWT_SECRET}   # EKS: ${file:/secrets/jwt-secret}
```